**A teammate told me that whoever starts a workflow run in Claude Managed Agents has to archive its threads afterward, or they pile up. Is that on us?**

Your teammate is describing ordinary subagent threads. A workflow run's session threads are handled differently in Claude Managed Agents (beta): the server archives them itself, so there's nothing for your code to do. While the run is open you couldn't archive them even if you tried. They're also exempt from the limit of 25 child threads per session, so they don't take places from your subagents.

To tell them apart when you list a session's threads, check `workflow_run_id`. It's `null` (`None` in the Python SDK) on every thread except those that belong to a run.